Policy exceptions take weeks at a defense-parts supplier, whose central AWS team denies access from any account outside the company. A developer building an internal parts-catalog search tool wants to know what to file first so the safeguards rollout doesn't stall.

Enterprise Frontier Safeguards (EFS), in beta on Claude Platform on AWS, has Anthropic reading and writing the customer's Amazon S3 bucket. If an AWS organization uses resource control policies (RCPs) to block outside accounts, it needs an exception for Anthropic's AWS account, and that request should go in early. The bucket's cloud account and region should be decided before setup begins too; Anthropic recommends `us-east-1` among the supported AWS regions. The developer files the RCP exception request and records the chosen account and region in the same ticket.